**Keeping a saved plugin list from erasing changes made in claude.ai**

A plugin list stored in your own repository goes stale whenever the Bundle changes elsewhere. People can edit it in claude.ai, even under read-only mode, and connecting a credential brings in Anthropic's plugin for certain services. Pushing the stale copy through the beta Claude Tag API for Claude Enterprise would remove those additions. The safe sequence has three steps: call Get Bundle Plugins, fold the new plugins into your copy, and only then call Update Bundle Plugins.